**Q: Am I reading it correctly that the claude-for-manufacturing NCR needs a written justification for the suspect quantity, and the number alone won't do?**

You are. The plugin's contract for the nonconformance report (NCR) requires a string field, `scope_reasoning`, that explains why this scope was chosen and not a narrower one. Its wording is, "The reasoning is shown, never just the number." Deciding whether a cause is a one-off or run-wide is treated as an explicit judgment with a stated assumption. The consuming skill, `root-cause-capa`, needs that reasoning because a run-wide cause and a single-part cause point at different root causes.